**Making group-based policies work with Okta**

A Claude apps gateway managed policy such as `match: { groups: [contractors] }` depends on the gateway knowing which groups a developer belongs to. Okta sends that information under two conditions. The Okta app's groups claim filter must let the groups through, and the sign-in must ask for the `groups` scope. The first is configured in Okta. The second is configured in `gateway.yaml`, by adding `groups` to the `scopes` list of the `oidc` section:

```yaml
oidc:
  issuer: https://example.okta.com
  scopes: [openid, profile, email, offline_access, groups]
```